**Short reference on async calls: what it is and isn't**

The short reference is a label that the Claude API gives each async call (a custom tool call answered first with `status: "running"`) through the text it adds to the call's results. Claude is its only user. It differs from the call's `id`, and the application never sends or parses it. It isn't hidden, because it can surface in Claude's responses or thinking, where end users or any other readers can see it. Its presence is no evidence that a result is real.